**Got a curl command for checking a self-hosted environment's work queue on the Claude API?**

This calls the beta Poll for Work endpoint at `api.anthropic.com`:

```bash
curl https://api.anthropic.com/v1/environments/$ENVIRONMENT_ID/work/poll \
    -H 'anthropic-version: 2026-10-21' \
    -H 'anthropic-beta: managed-agents-2026-04-01' \
    -H "Authorization: Bearer $ANTHROPIC_API_KEY"
```

Set `ENVIRONMENT_ID` to your self-hosted sandbox environment's ID and `ANTHROPIC_API_KEY` to your key, which travels as a bearer token. It is a GET request. Because the command includes no `block_ms` query parameter, it won't wait: the call returns immediately when no work is available. Treat it as a reference, since the pre-built environment worker in Anthropic's SDKs and CLI performs this polling automatically and you don't need to run it yourself.